Pairing Claude Sonnet 5.5 with Sonnet 4.6, Claude Sonnet 5, Claude Opus 4.6, Claude Opus 4.7 or Claude Opus 4.8 as its advisor makes a Claude API request fail with a 400. In this arrangement Claude Sonnet 5.5 is the executor, meaning the model that runs the request. When an integration switches its executor to Claude Sonnet 5.5 and this error appears, the value to inspect is the `model` field of the advisor tool.